For two weeks a freelance developer has been rewriting the same prompt. It tells the model to say where each statement came from, and the results keep shifting: good references on one run, missing ones on the next. The testing is eating his schedule.

Anthropic described this pattern when it announced Citations on June 23, 2025. According to Anthropic, developers previously relied on complex prompts instructing Claude to include source information, which often resulted in inconsistent performance and significant time spent on prompt engineering and testing. Citations is an API feature built for the underlying need, which is verifying the sources behind AI-generated responses. The developer adds his documents to the context window, and Claude automatically cites claims inferred from them. The announcement listed the new Claude 3.5 Sonnet and Claude 3.5 Haiku as supported.